**Q: I have single-cell RNA-seq data and want help throwing out the bad cells. Does Anthropic's Bio-Research plugin have anything for that?**

Yes. The Bio-Research plugin, in Anthropic's GitHub repository anthropics/knowledge-work-plugins, includes a skill called single-cell-rna-qc. It runs automated quality control (QC) on single-cell RNA-seq data following scverse best practices, using filtering based on MAD (median absolute deviation) thresholds and producing comprehensive visualizations. The skill is meant for requests to run QC, filter low-quality cells, assess data quality, get QC metrics or plots, detect outliers with MAD, or follow scverse/scanpy best practices. Removing low-quality cells falls squarely within that list.